"Quality not checked" is the label that the `/claude-api latency-optimize` workflow puts on timing results when a Claude application has no eval, meaning no test that scores its answers. Without one, the effect of a latency change on quality can't be checked. The workflow skips its question about how much quality can drop and says instead: "No eval, so quality can't be checked. I'll label results 'quality not checked'." Changes in that situation remain proposals, not wins.